Priya maintains a support bot that retries a conversation on another model and sends a `fallback_credit_token` so the retry gets repriced. Her logs show the credit was refused, and she has been deleting request fields by trial and error.

The beta Messages API (`POST /v1/messages`) can tell her which fields to drop. In the response, `usage.fallback_credit.status` has type `not_applied` and a `reason`. When that reason is `variant_fields_present`, the status also carries `remove_to_redeem`, an array of request fields to remove before retrying so that the retry can redeem the token.

The array appears exactly in that case, and then it is never null and never empty. For any other reason, such as `expired` or `body_mismatch`, it is absent. It names only fields from her own request, and only after the sealed variant hash matched. Priya can remove the listed fields and send the request again.